# Worked example: the Claude Code sandbox in an unprivileged Docker container

A developer runs Claude Code on Linux inside an unprivileged Docker container and turns the sandbox on. Two problems appear.

**Problem 1: the sandbox can't mount `/proc`.** The Linux sandbox uses bubblewrap, which mounts a fresh `/proc`, and that mount doesn't work in an unprivileged Docker container. The Boolean `sandbox.enableWeakerNestedSandbox`, `false` by default and available on Linux and WSL2 only, addresses this case. Set to `true`, it makes the inner sandbox bind-mount the `/proc` that the container already has. Process information that a fresh mount would hide becomes visible, which reduces security. The developer first confirms that the outer container already provides the isolation needed, since that is the only condition under which the key should be used.

**Problem 2: a build tool checks `/etc/hosts` at startup and is refused.** The denial is expected, yet it is reported, because `sandbox.ignoreViolations` is unset by default and every violation shows up. That setting is an object. Each key is a substring matched against the command, with `*` matching every command, and each value is an array of violation substrings, usually paths.

The developer's `~/.claude/settings.json` ends up as follows:

```json
{
  "sandbox": {
    "enabled": true,
    "enableWeakerNestedSandbox": true,
    "ignoreViolations": {
      "*": ["/etc/hosts"]
    }
  }
}
```

The tool's access to `/etc/hosts` is still blocked. Only the report is gone, both from the violations and from what Claude sees.

Both keys can go in any settings file, with limits on project and local settings. The same placement applies to `sandbox.enableWeakerNetworkIsolation`, a macOS key that also sits directly inside `sandbox` and also reduces security.